Item (a) of the Escalation rule in `/math-proof:siege` (math-proof plugin) begins "Every query attacks". A query sent to a worker must attempt the missing statement (the one unproved step in the judge's chain), the [GOAL] claim itself, or a question whose answer would settle or strictly reduce one of them. Settling it for part of the objects only does not count as a reduction. Writing up, polishing, re-deriving or verifying results that do not complete the [GOAL] chain belongs to the proof-writing steps after the rounds, which have their own query budget.